Resending an empty Messages API response unchanged accomplishes nothing, since Claude considers the turn finished. Fix the message structure first, for example by removing text placed right after tool results. If empty replies persist and no async tool call is running, the last resort is a continuation prompt in a new user message. This Python SDK snippet for `claude-opus-5-6` assumes that `client`, `messages`, and the earlier `response` exist.

```python
if response.stop_reason == "end_turn" and not response.content:
    messages.append({"role": "user", "content": "Please continue"})
    response = client.messages.create(
        model="claude-opus-5-6", max_tokens=1024, messages=messages
    )
```